`model_binding_mismatch` is the result of the model check in preserved thinking on the Claude API. Each `thinking` block's `signature` records the model that produced it, and the model check asks whether the model now handling the request reads blocks from that producer. The mismatch arises when a conversation goes to a model that cannot read its earlier thinking, as in a downgrade, a cheaper-model route or a fallback. It does not indicate a history edit. It also comes without a `pattern` value and without a header.